**Does every organization get project tag reports?**

*Total beginner. I installed the `ant` CLI a while back, and I assumed that anyone with an Analytics API key could break down Claude spend by project tag. I get a `400`.*

Not every organization can. In the Usage and Cost Analytics API, reports by project and project tag are a beta feature with the header `analytics-usage-cost-2026-08-24`, and an organization that has no access to project tags receives a `400` error. The support article "Track spend by cost code with project tags" (https://support.claude.com/en/articles/18251257-track-spend-by-cost-code-with-project-tags) says who has access.

Since your install is old, update it before anything else. Troubleshooting these reports begins with the latest version of the `ant` CLI, or of the SDK if you use one.